**How the judge prepares the commit wave in /math-proof:siege**

The `/math-proof:siege` skill, part of the math-proof plugin for Claude Code, attacks one hard mathematics problem in rounds. A judge sub-agent writes queries, and fresh workers, which the briefs call engines, answer them. Unless the run's final goal was both proved and checked twice during the rounds, a last wave of full proof attempts, the commit wave, runs before finalizing. The SELECT BRIEF sets it up. `DIR` is the run directory.

1. Read the problem, the judge's notes, the draft `DIR/proof.md`, the final round's results and the claims ledger.
2. Find every result that has a concrete route toward the goal, meaning a named lemma chain or a specific construction.
3. Keep at most `{MAX_COMMIT}` of them. A smaller number is fine, since only routes with something concrete qualify.
4. Give each chosen route a commit query at the full thinking budget, saved as `DIR/r3_q1.md`, `DIR/r3_q2.md` and onward, in this form:

```
Route: [the route]. Write the full rigorous proof.
```

5. Put the route's actual content in the file, never a pointer to it. The engine sees the query file followed by the problem statement and nothing else. The problem statement is not copied into any query.
6. Add the verify query, `DIR/r3_verify.md`, which asks for a step-by-step check of the draft. For every inequality, interchange, cited result and "it follows that", the checker says whether it follows as written. It lists each error or gap in order of severity and states explicitly whether the main claim is proved.
7. Use python3 if a quick computation would settle which routes are real, rewrite `DIR/notes.md`, and reply in under 100 words with the list of files written.